The entity-compliance skill of the corporate-legal plugin (`anthropics/claude-for-legal`) has Claude show a summary once the compliance tracker has been generated. It counts entities, jurisdictions and filings, breaks filings down by status, and names the report command to run next:

```
Entity compliance tracker initialized.

Entities: [N]
Total jurisdictions: [N]
Filings tracked: [N]

Status summary:
  ✅ Current:   [N]
  ⏰ Due soon:  [N] (next 90 days)
  🔴 Overdue:   [N]
  ❓ Unknown:   [N] (confirm with registered agent)

Run /corporate-legal:entity-compliance --report to see what's due.
```